SDK v2 of Zoom's web SDK picks its video mode automatically, says the HD video resolution guide in the Zoom plugin for Claude. The choice is between WebRTC mode, which is the primary one, and WebAssembly mode, which is the fallback. Two things drive the selection: network conditions and device conditions. The plugin is partner-built and lives in the anthropics/knowledge-work-plugins repository.